# Troubleshooting: an MCP security advisory is not reaching the right maintainer

**Symptom.** You filed a private security advisory against a Model Context Protocol (MCP) repository and need help getting it to the maintainer who can act on it.

**Who helps.** The MCP Security Interest Group (Security IG) offers a known point of contact for reporters in exactly this position. The help is routing: it is meant for people who have already filed the private advisory and need a path to the correct maintainer.

**Why this group.** The Security IG is the MCP community's first stop for MCP-specific security matters. Disclosure questions are one of three things it vets, alongside incoming threats and security-relevant proposals. As an Interest Group, it sends validated work onward to the owning Working Group or SEP (a numbered MCP proposal).

**If the report concerns an SDK.** The Security IG and the SDK maintainers coordinate the handling of SDK security advisories, and they also work together on security defaults that apply across SDKs.

**Where the group can be found.** It gathers in the `#security-ig` channel of the MCP Contributors Discord, where discussion is asynchronous and the agenda for the monthly call is put together. That channel is open to anyone who joins. Den Delimarsky (GitHub @localden) and Paul Carleton (GitHub @pcarleton), both from Anthropic, serve as facilitators for the initial term.

**Afterward.** Reporters who want to stay are welcome to participate. The group seeks people who will engage with proposals and drive work forward rather than watch.